Before a board meeting, a non-executive director at a lender wants to hear how a bank's technology chief explains the choice of an AI partner. Rodrigo Castillo, Chief Technology Officer of Commonwealth Bank of Australia, gave his reasoning in Anthropic's guide "Claude for the financial industry." He called the strategic partnership with Anthropic "foundational to our success and our strategy to become a global leader in AI innovation in banking." Castillo pointed to two things taken together: Claude's advanced capabilities and Anthropic's commitment to safety. That combination, he said, is "central to our purpose of harnessing AI responsibly," as the bank drives for transformation in critical areas like fraud prevention and customer service enhancement. The director can quote this as Castillo's view of his own bank's partnership.